**Doing other work while Claude finishes a browser task**

A long task with many steps doesn't tie the user to one tab. After starting it in Claude in Chrome, a person can move to a different tab and Claude continues, as long as the Chrome browser remains open. Turning on notifications removes the need to keep checking, since an alert arrives if permission is needed or the job is done. The extension calls this capability background workflows.